**Exception naming in the Ruby, Java and PHP SDKs for the Claude API**

Three Anthropic SDKs cover the same HTTP statuses with classes whose names look alike but are not interchangeable. Each keeps them in its own namespace: `Anthropic::Errors::*` in Ruby, `com.anthropic.errors.*` in Java and `Anthropic\Core\Exceptions\*` in PHP.

| Failure | Ruby | Java | PHP |
|---|---|---|---|
| 400 | `BadRequestError` | `BadRequestException` | `BadRequestException` |
| 401 | `AuthenticationError` | `UnauthorizedException` | `AuthenticationException` |
| 403 | `PermissionDeniedError` | `PermissionDeniedException` | `PermissionDeniedException` |
| 404 | `NotFoundError` | `NotFoundException` | `NotFoundException` |
| 422 | `UnprocessableEntityError` | `UnprocessableEntityException` | `UnprocessableEntityException` |
| 429 | `RateLimitError` | `RateLimitException` | `RateLimitException` |
| >=500 | `InternalServerError` | `InternalServerException` | `InternalServerException` |
| Network | `APIConnectionError` | `AnthropicIoException` | `APIConnectionException` |
| Base | `APIStatusError` / `APIError` | `AnthropicServiceException` | `APIStatusException` / `APIException` |

Ruby ends every name in `Error`, while Java and PHP end theirs in `Exception`. Each PHP name is the Ruby name with that suffix swapped, including the two base classes.

Java matches PHP on six rows and departs on three. A rejected credential (401) is `UnauthorizedException` in Java rather than `AuthenticationException`. A network failure is `AnthropicIoException` rather than `APIConnectionException`. The Java base class is `AnthropicServiceException`, where Ruby and PHP each list a pair.

Qualification matters in Ruby and PHP because the classes sit in a dedicated errors namespace. The Ruby class for a 429 is written `Anthropic::Errors::RateLimitError`, and the bare form `Anthropic::RateLimitError` is wrong. Its PHP counterpart is written `Anthropic\Core\Exceptions\RateLimitException`.